Organization webhooks, a beta feature on the Claude API, can notify an organization about the state of its customer-managed encryption key (CMEK). One event can arrive after someone disables the key or removes Anthropic's access to it. Another event arrives when the key works again. Some cases send no event, so the absence of an event doesn't prove that the key is unchanged.